**Message threads and on-demand compaction**

Message threads on Claude Platform don't support on-demand compaction, the beta feature (header `compact-2026-09-04`) in which an application sends the `compaction` parameter and gets a conversation summary in place of a reply. Threads do have a different compaction option on some platforms. On the Claude API, Claude Platform on AWS, and Claude in Microsoft Foundry, a message thread accepts one form of threshold compaction, meaning compaction at a token threshold.